The risk calibration table, built during setup from a company's past launch reviews, is central to the Product Counsel Plugin in Anthropic's claude-for-legal repository. The plugin's README states the risk directly: "The calibration table is the whole thing. If it's wrong, every review is wrong." It advises re-running setup whenever the company's risk posture changes, and its examples are a new regulator, a new consent decree and a new GC.